A file-lookup tool expects a path, but the streamed call from Claude reaches the Java application with no fields at all. Two causes lead to this in the Anthropic Java SDK: either the input was cut short, or it failed to be valid JSON. Both are delivered as `{}`. When your own code, and not a tool runner, is what executes tools, examine the input and consult `stopReason()` before letting the call proceed.